claude.ai does not reach an MCP server from each user's own address. Its traffic is proxied through Anthropic's egress, so every web user arrives from the same small set of IP ranges. The abuse-protection reference of the `build-mcp-app` skill, in Anthropic's `mcp-server-dev` plugin, lists them:

```
160.79.104.0/21
153.61.216.0/21
2607:6bc0::/48
```

For documentation of these addresses, the reference points to https://platform.claude.com/docs/en/api/ip-addresses.